**I added the bash tool to a Claude request and budgeted only for its definition. I assumed that figure was the whole overhead for having tools enabled. Is it?**

It isn't. The input tokens for the bash tool definition (325 on Claude 4.7 and later models and Claude Mythos Preview, 244 on Claude 4.6 and earlier models) cover only that definition. The Claude API also applies a tool use system prompt whenever a request contains any tool, and that prompt is specific to each model. The two amounts stack: the bash definition's tokens are added to the tool use system prompt's tokens. To estimate fixed overhead, add the bash figure to the tool use system prompt size for the model you call.